**The income statement in Task 2 of the initiating-coverage skill**

An income statement, also called a profit and loss statement or P&L, moves from a company's revenue down to its earnings. In the initiating-coverage skill, part of the equity-research plugin in Anthropic's financial-services repository, Step 4 of Task 2 (Financial Modeling) is titled Build Income Statement. It directs Claude to create a full P&L with 40-50 line items. The top of the statement is linked to earlier work: revenue comes from the Revenue Model tab, and cost of revenue comes from the breakdown of cost of goods sold (COGS).

The template fixes the sequence of the statement. Total revenue comes first, then total COGS, then gross profit. Operating expenses follow. Below them sit EBITDA (earnings before interest, taxes, depreciation and amortization) and then EBIT (earnings before interest and taxes). Three rows come next, in the order interest expense, interest income and other income/(expense), and they lead to pre-tax income. Income tax and net income follow, and the statement finishes with shares outstanding and earnings per share (EPS).

Ratio rows are placed beneath the figures they describe. Total revenue carries YoY Growth %, meaning year-over-year growth. Gross profit carries Gross Margin %, EBITDA and EBIT each carry their own margin, income tax carries Tax rate %, and net income carries Net Margin %.

At the bottom, the template reports share counts and EPS on two bases. The rows are Basic shares (M) and Diluted shares (M), both stated in millions, followed by Basic EPS and Diluted EPS.